**Q:** Clicking my "Sign in with Claude" button hits `/auth/claude` on my own domain, and I never built anything there. Is Anthropic supposed to serve that path?

**A:** No, that route is yours to provide. In Claude Platform OAuth (beta), the sign-in button's `href` targets the route on your application's back end that starts the sign-in. `/auth/claude` is the path used in Anthropic's sample:

```html
<a class="claude-button" href="/auth/claude">
  <!-- inline Claude logo SVG -->
  Sign in with Claude
</a>
```

Either implement your sign-in-starting route at `/auth/claude`, or set the `href` to wherever that route lives in your app. Endpoints and parameters of Claude Platform OAuth can change while it is in beta.